**Custom connectors and unverified services**

A custom connector lets you add any third-party connector to Claude, provided you have the URL of its remote Model Context Protocol (MCP) server. That openness comes with a warning: custom connectors allow connections to unverified services, and Claude can access those services and perform actions inside them. Review Claude's security and privacy guidance for connectors before you add one.